**I write variance commentary every month and it never sounds the same twice. How does Anthropic's finance team draft its monthly review with Claude?**

Alice Fong of Anthropic's corporate finance and strategy team described the process in May 2026. The monthly financial review is a Google Doc with a tab for each month, structured as a variance analysis against forecast. To write up a month, she drops in the relevant table from the financial model, links the supporting context, and asks Claude Cowork for a first pass in the voice the team already uses: "revenue was A versus B, off by C%, driven by D." She edits from there. On your consistency problem, Fong says Claude keeps the voice steady month over month when she references the prior month's document.